**Long-edge and visual token limits on Claude Opus 5.6**

High-resolution image support, which Claude Opus 5.6 applies automatically, comes with these limits:

| Limit | Claude Opus 4.6, 4.5, 4.1 | Claude Opus 5.6 |
|---|---|---|
| Long edge | 1,568 pixels | 2,576 pixels |
| Visual tokens | 1,568 | 4,784 |

Code that rescales point or bounding-box coordinates should use the Claude Opus 5.6 column. Calculations that keep the lower figures can produce wrong coordinates.